**Q: Our Admin API key has `write:compliance_review_cases`, yet one particular case gives us a 403 when we try to respond. I figured the scope lets us answer any case. What's going on?**

Check `error.details.error_code` in the error. If it reads `case_reviewed_by_end_customer`, your end customer reviews that compliance review case instead of you. The Claude API's beta Respond to Review Case endpoint (`POST /v1/compliance/review/cases/{case_id}/respond`) returns a 403 with that code for such cases. The scope lets an Admin API key call the endpoint, but the API still rejects your response on a case that your end customer reviews in your place.